# Self-test: five true-or-false statements about MCP tunnels on Docker Compose

These statements concern a Claude Enterprise MCP tunnel, whose stack includes a proxy and a tunnel client. A route maps a name to the internal URL of a server.

**1. `http://docs-mcp.example.corp:8080/mcp` is a valid route URL.**
False. The form is `scheme://host:port`, and a path is not permitted. Switching the scheme to `https://` adds a requirement: `include_system_cas` or a mounted `ca_file` in the proxy settings.

**2. You should substitute your real tunnel ID for `${TUNNEL_ID}` in `config/tunnel-client.yaml`.**
False. The `relay` block keeps `tunnel_id: ${TUNNEL_ID}` unchanged, next to `token_file: /etc/tunnel-client/connect-token`.

**3. A further install of an existing tunnel can define its own set of routes.**
False. It uses the same routes as the existing install.

**4. A certificate authority (CA) created for the "Your own CA" option lasts five years.**
True. The `openssl req -x509` command uses `-days 1825`, an EC key on `secp384r1`, and `-sha384`. The subject is `CN=MCP Tunnel CA`, and the extensions are `basicConstraints=critical,CA:TRUE,pathlen:0`, `keyUsage=critical,keyCertSign,cRLSign`, and `subjectKeyIdentifier=hash`. The CA serves this tunnel only, and you replace it more than 90 days ahead of its expiry.

**5. With "Your own server certificate", the deployment renews the certificate for you.**
False. You remove the `setup` service from `docker-compose.yaml`, and no renewal job runs, so renewal before expiry falls to you. You check the certificate, stop if the check fails, and otherwise install the pair:

```bash
sudo install -m 0600 -o 65532 -g 65532 /path/to/tls.crt /path/to/tls.key data/
```